Lucia wants to try an agent sandbox on a desktop in her home office. The machine has no public address, and she wonders whether she must open a port so that jobs can reach it.

She does not need to with the Docker sandbox from the MongoDB Atlas cookbook for Claude Managed Agents (anthropics/claude-cookbooks). That sandbox has no webhook, meaning no address of hers that gets called when work is ready. Instead, the host runs `ant beta:worker poll`, which long-polls the environment directly for work. Nothing needs to be exposed to the internet.

This differs from the webhook-started providers among the self-hosted sandbox demos in the claude-quickstarts repository. After Lucia runs `./start.sh`, the first line she should see shows the polling:

```
[start] polling env=env_... base=https://api.anthropic.com
```